Hitting the `max_tokens` limit in the middle of a tool call and producing invalid JSON for a tool call lead to opposite outcomes when the Anthropic Java SDK runs tools over a Claude stream. The truncated call never executes, but the one with invalid JSON does. A tool that looks up an order, for instance, should confirm its input before doing the lookup. This behavior belongs to the streaming tool runner, `toolRunner.streaming()`.